**Prompt chaining**

Prompt chaining breaks a complex task into smaller subtasks, and each subtask gets Claude's full attention. According to reference answers in the evaluation set of the Claude Cookbook guide "Retrieval augmented generation" (July 2, 2024), this improves accuracy and reduces errors and inconsistencies compared with having Claude handle the whole task at once in a single step.